**Q: I only need the newest caption and the languages in use, not the entire Zoom transcript. I believe the web Video SDK has getters for just that?**

It does. The transcription client in the Zoom Video SDK for Web, obtained with `client.getLiveTranscriptionClient()`, has four such methods. `getLatestTranscription()` and `getLatestTranslation()` return the most recent transcription and translation. `getCurrentTranscriptionLanguage()` and `getCurrentTranslationLanguage()` return the languages currently in use for each. The transcription guide in the Zoom plugin, a partner-built Claude plugin in anthropics/knowledge-work-plugins, calls all four without `await`:

```javascript
const latest = transcriptionClient.getLatestTranscription();
const latestTranslation = transcriptionClient.getLatestTranslation();

const transcriptionLang = transcriptionClient.getCurrentTranscriptionLanguage();
const translationLang = transcriptionClient.getCurrentTranslationLanguage();
```